**Machine-to-machine authentication for MCP**

One piece of software can authenticate to a Model Context Protocol (MCP) server without any user taking part, by means of the OAuth 2.0 client credentials flow. MCP makes that flow available through an authorization extension called OAuth Client Credentials. Because support varies by client and is never on by default, the MCP client in use must support the extension explicitly.